**I have a user ID from a Zoom meeting, which is just a number. Can I turn it into the person's name on Windows?**

Yes, in two calls. The Windows raw video capture guide in the Zoom plugin (a partner-built plugin in Anthropic's knowledge-work-plugins repository) passes the ID to the participants controller's `GetUserByUserID`, which hands back an `IUserInfo*`. That object's `GetUserName()` returns the name as a `const wchar_t*`, a wide-character string, so the example prints it with `std::wcout`:

```cpp
IUserInfo* userInfo = participantsCtrl->GetUserByUserID(userId);
if (userInfo) {
    const wchar_t* userName = userInfo->GetUserName();
    std::wcout << L"[VIDEO] User name: " << userName << std::endl;
}
```

Here `participantsCtrl` is the `IMeetingParticipantsController*` obtained from `meetingService->GetMeetingParticipantsController()`. The example tests the `userInfo` pointer before using it.